**Q: A release is slipping. How would an Asana manager find out why, and does an executive need to log into Command to check?**

Command by Asana, the product Asana's engineering organization runs on, keeps cycle data all in one place. A manager can therefore ask in chat why a release is off track and what tradeoffs would bring it back. Command answers from the data with what's driving the signal and which changes to trade. Logging in isn't required: according to Anthropic's September 29, 2026 article, all of it is exposed through Asana's MCP server, the connection that lets an assistant like Claude read it. Someone like Chief Product Officer Arnab Bose or Asana's CTO can ask Claude what's on track without opening Command.